An error that spells out a permission by name tells you the account's role can't perform the webhook operation you attempted. For example, replacing a signing secret with `POST /v1/organizations/webhooks/{webhook_endpoint_id}/regenerate_signing_secret` requires the `admin` organization role when you use a personal or service account key, so an account with only `developer` is refused. In organization webhooks on the Claude API (beta), that refusal arrives as a `403`. A credential of a kind these requests don't accept is a separate case and gets a `404`.